# Design Memo: A Faster Coding Assistant on the Claude API

Our assistant runs long, streamed sessions over a repository through the Claude API. This memo records four latency decisions.

**File reads start mid-stream; edits do not.** A streamed response marks the end of each tool call with its own `content_block_stop` event. For our independent, read-only file and search tools, the loop checks the parsed input against the tool's schema and starts the tool at that event. If the response finishes with a stop reason other than `tool_use`, the result is dropped. The edit tool follows the usual rule of checking the stop reason first, because the early start is an exception limited to read-only tools.

**Deterministic steps leave the model.** Converting YAML to JSON, finding a file's owner by key and totaling changed lines are done in application code. None of them needs a model call.

**Module surveys become subagents.** Each independent module is examined in a separate request with its own context, and only the finding comes back. The survey waits for the slowest module instead of all of them in sequence. Since each subagent reads its own context, cost may increase, and our cost limit counts the main agent and subagents together.

**Compaction moves to the background if possible.** Compaction replaces older turns with a summary that the model writes on the server. Under a token threshold, the request that crosses it must write the summary first, so that developer's turn waits. Where the on-demand form is offered, we send a separate background request while room remains in the context, and no turn waits. Recall gets checked on our eval in either case.